**`Authorization` and `anthropic-beta` forwarding for subscription traffic**

`Authorization` and `anthropic-beta` are request headers that an LLM gateway has to handle correctly for some Claude Code traffic. When a request is authenticated by a saved claude.ai subscription login and the gateway passes it on to Anthropic, the gateway must forward the `Authorization` header and the OAuth capability carried in `anthropic-beta`. Such traffic arises when only `ANTHROPIC_BASE_URL` is set, with no gateway credential or company sign-in.